**When `compactBeforeNextTurn()` takes effect (Anthropic TypeScript SDK)**

`runner.compactBeforeNextTurn()` schedules a compaction on the beta tool runner; it does not perform one on the spot. The current turn finishes first, tool calls included, and a turn paused with `pause_turn` is resumed and completed. Then the runner requests a summary, swaps its message history for the compaction response from the API, and continues. Called before you start iterating, it makes the compaction the first request, unless a paused turn must be finished first. The `compact-2026-09-04` beta has to be in `betas`.